Getting Claude to analyze a data file with its research plugins takes an attachment and a signal. After starting a new chat and attaching the data, the user either picks **Science** from the **+** menu in the message box or mentions Claude Science by name in the question, as in a message beginning "Use Claude Science to test whether". When the data fills an entire folder, the **Add folder** option under **+** in the Claude desktop app brings it in. The **Claude Science: Research and analysis** plugin set must be added for the analysis to run.